**How old is the health reading for my bucket?**

A developer who repairs a customer-owned storage bucket at noon and queries the Claude Admin API a minute later sees the verdict of an earlier check, because the response isn't a live test. The age of that verdict is in `status.last_checked_at`, and the verdict itself, pass or fail for the most recent check that reached a result, is in `status.healthy`. Both belong to the response of `GET /v1/organizations/external_storage/{external_storage_id}`, sent with the `anthropic-beta: efs-2026-10-01` header.